**Q: I figured purge protection was an optional extra. Does a vault for Claude's customer-managed key really need it?**

It does. An Azure Key Vault that holds a Claude customer-managed encryption key (CMEK) must have two settings at `true`: RBAC authorization (`properties.enableRbacAuthorization`) and purge protection (`properties.enablePurgeProtection`). You can read both with `az keyvault show`.

When purge protection comes back as `false` or `null`, turn it on first, before you continue with the rest of the setup. The change goes one way only: once purge protection is on, you can't turn it off again. Make sure you've picked the vault you want before you enable it, and confirm in the same output that RBAC authorization reads `true`.